**The SDK thread helper and async results during replay**

The SDK's thread helper works with message threads, the Claude Messages API beta (`message-threads-2026-08-12`) that stores a conversation on the server for a short time. Its replay sends the full conversation again in a new thread. Where that conversation holds a running result or a late result, two kinds of result defined by async tools, the helper resends it as you sent it.